An engineer at a small accounting-software company maintains a large amount of supporting code around a language model. It helps the model call tools, keep track of a long task and run programs. He wonders whether the model itself now handles some of these jobs.

The description of "The expanding toolkit", a session of Code w/ Claude 2026, addresses his question. It says that over the preceding year, "capabilities that used to require heavy scaffolding have moved into the model." Scaffolding here means supporting code built around the model, like the code that he maintains. The description names four such capabilities: reliable tool use, context management, writing and running code, and computer use. It ends the list with "and more", so the four aren't presented as complete. The session also shows what changed between model generations.